**Does Anthropic consider it uncertain whether AI will change life sciences?**

It does not. In the closing vision of its Enterprise AI Transformation Guide for Life Sciences, Anthropic treats the change as settled and places the uncertainty elsewhere. The wording is: "The question isn't whether AI will reshape life sciences. It's whether your organization will lead that change or follow competitors who moved first." For Anthropic, then, the open matter is each organization's position. A company either leads the AI-driven reshaping of the field or ends up behind rivals that acted earlier. This is Anthropic's contention, addressed to life sciences organizations reading the guide.